The control → track → prove framework covers guardrails on usage (control), oversight of spend (track), and attribution of value (prove) for Claude Code on Google Cloud. The claude.com article that lays it out, "Manage costs and demonstrate ROI for Claude Code on Google Cloud" (October 27, 2026), calls it "a stable starting point for measuring every aspect and outcome of your Claude Code deployment." The article expects that organizational use of Claude Code on Google Cloud, and the value derived from it, will both evolve as the amount and type of work delegated to Claude keep getting deeper and more diverse.